Watching a long session grind through thousands of trail descriptions, a hiking app's developer decides that the weekly job needs a $20 spending limit, and wonders whether it will also catch the session in progress.

A scheduled deployment in Claude Managed Agents (beta) accepts an optional `budget` on create or update, in the same shape as a session budget. In Python:

```python
updated_deployment = client.beta.deployments.update(
    deployment.id,
    budget={
        "type": "limit",
        "max_list_cost": {"amount": "2000", "currency": "USD"},
    },
)
```

The amount is in cents, so `"2000"` means $20, and it bounds each run separately. The change applies only to runs started afterward. A session already running keeps the cap it started with, so the update leaves this week's session alone. Its cap can be changed through the session itself.